Warming the Claude API prompt cache once meant asking for a one-token answer with `max_tokens: 1` and throwing that answer away. That workaround has been superseded by a request that generates nothing: the response has `content: []`, zero output tokens are billed, and the call is clearly a warm-up. The cache write itself is charged as usual. Code that still uses the old approach can switch to `max_tokens: 0`, provided it avoids rejected combinations such as `stream: true`.